**Q: Our Macs already granted Claude Desktop the Accessibility permission. I assume it's too late to stop Quick Entry from attaching documents open in other apps?**

It isn't too late. The boolean key `quickEntryFileSharingEnabled` (Claude Desktop on third-party deployments, since 3.6556.1) decides whether macOS users can attach, in Quick Entry, the file that another app's window has open. Turning it off takes effect even on machines where Accessibility access was granted earlier. Quick Entry then never asks for that permission, and when a user mentions another app's window with @ in a chat, the window comes without its file. Two things fall outside the key: other ways Claude uses the Accessibility permission, and files that users attach themselves.